**Worked example: the top of a tear sheet**

This example builds the opening elements of a document with the component functions of the tear-sheet skill in the S&P Global plugin (anthropics/financial-services on GitHub). The functions use the `docx` Node library, which measures font sizes in half-points. The company name and sector below are placeholders.

```javascript
const [banner, kvTable] = createHeaderBanner(
  "Example Company",
  [{ label: "Sector", value: "Example sector" }],
  [{ label: "Market Cap", value: "$124.7B" }]
);
const heading = createSectionHeader("Earnings Highlights");
```

`createHeaderBanner` hands back an array with two elements. The first, `banner`, is a left-aligned paragraph holding the company name in bold at size 36, which is 18pt. Its text color is `COLORS.HEADER_TEXT` ("FFFFFF") and its fill is `COLORS.PRIMARY` ("1F3864"), applied with `ShadingType.CLEAR`. Spacing after it is 0.

The second element, `kvTable`, has one row and spans 100% of the width. Its two cells each take 50%, have `BorderStyle.NONE` borders and are filled white. The left cell receives `leftFields` and the right cell receives `rightFields`. Every `{ label, value }` object becomes its own paragraph, so the right cell here shows "Market Cap" in bold followed by "$124.7B" in regular weight, both at size 18.

`heading` is one paragraph of bold PRIMARY-colored text at size 22 (11pt), spaced 240 (12pt) before and 0 after. The thin line beneath it is the paragraph's own bottom border, `BorderStyle.SINGLE` at size 1 in `COLORS.TABLE_BORDER` ("CCCCCC").

All of this text is in Arial, set by the constant `FONT`. The remaining `COLORS` entries are ACCENT "2E75B6", TABLE_HEADER_FILL "D6E4F0", TABLE_ALT_ROW "F2F2F2" and FOOTER_TEXT "666666".